Fitting a static Instagram post to a particular audience involves more than its words. Both the text and the graphics may need to follow a documented brand voice, use the audience's language, suit the regional context, match the reading direction and respect cultural nuances. In the Claude marketplace plugin Instagram Posts Skills - Automations.app, the skill listed for making these adaptations is instagram-brand-voice-localization.